Background compaction allows one outstanding compaction request at a time. In this Claude API beta, where a summary is written while the conversation continues, an application must not start another compaction request until the pending one has been swapped into the history or has failed. Failure includes any response whose `stop_reason` is something other than `"compaction"`: such a response contains no summary. The application then keeps its full history, and with nothing pending, it may start a new compaction request.